**`Required flag` from `ant` even though the body had the field**

`Required flag` is the error that Anthropic's `ant` CLI usually reports after it misses a stdin body and a required field is left unset. The field may well be in your JSON or YAML, but `ant` never read it. The error appears only when something required is missing. If nothing required is absent, `ant` sends the Claude API request without the body and prints no warning, so success is no evidence that the body was received.